**Q: On the widget side of an MCP App, when do I get the ordering key from my server, and what do I do with it?**

Shortly after `connect()` resolves, the host delivers the tool result that mounted this particular widget through the `toolresult` event of the `@modelcontextprotocol/ext-apps` SDK. In the supersession pattern, which keeps only the newest copy active in a Claude conversation, that result's `structuredContent` holds the election key, a `{createdAt, seq}` pair. The widget opens a `BroadcastChannel` and broadcasts the key to its siblings, but only if the event carries it. In TypeScript:

```ts
app.addEventListener("toolresult", (params) => {
  const sc = params.structuredContent as { createdAt?: number; seq?: number } | undefined;
  if (sc && Number.isFinite(sc.createdAt)) {
    // broadcast the key on the channel
  }
});

await app.connect();
```